A print shop's label printer is slow, so jobs requested by the packaging agent sit in line for several minutes. One afternoon a clerk halted the agent after spotting a typo, yet two hundred wrong labels still came out.

The print action is a custom tool in Claude Managed Agents (beta), so the shop's own application executes each call. A custom tool call can close before the application gets to it, for example after the session is interrupted, and a closed call should be skipped. Having `evaluated_permission` set to `allow`, or an approved `ask`, does not change that. The developer should confirm that a call is still open right before printing. Tool runners and environment workers in Python SDK 2.16.0, TypeScript SDK 1.16.0, Go SDK 2.17.0 and later can handle this logic.